`cmek_key_disabled` is an error code of the Claude Messages API, returned with a 400 error. It appears on requests in a workspace that uses a customer-managed encryption key (CMEK) while that key is disabled. A CMEK key lives in the customer's own key management service, and re-enabling it brings back access to the data it protects.